**A colleague insists that every redirect URI of a Linked billing app has to sit under the homepage's domain, always. True?**

That's the default at publishing, but Linked billing (Claude Platform OAuth, beta) has two cases where non-local redirect URIs can be elsewhere.

The first is at publishing. If domains that your organization has already proven cover the homepage and every redirect URI that isn't local, the Claude Console skips **Prove your domain**, and the URIs needn't be on the homepage's domain. The second follows a change to a live app's homepage or a redirect URI. The URIs can then be on other domains if your organization proves each one.

Separately, local URIs (`localhost`, `127.0.0.1`, `[::1]`) are exempt, and the rule doesn't apply with invoiced billing.